`hs_note_body` holds the text of a HubSpot note, and the lead-triage skill in Anthropic's small-business plugin pulls it through the contact → notes association. The skill's HubSpot reference states that note bodies are engagements and never arrive with the contact property pull. The contact field `num_notes` only says that a note exists. Because the urgency keywords live in the bodies, the skill's +15 keyword signal cannot fire unless those bodies are actually read.